**Q: My teammate says `thread.fork()` is just shorthand for building a new Claude message thread helper from `thread.params`. True?**

Not quite, and request options are one place where they diverge. In the SDK helper for message threads (a beta Claude API feature that holds the conversation on the server between turns), a fork carries over three things: the conversation, the fields, and the request options. The params carry only two, the fields and the full conversation. Anyone who starts a thread from the params must therefore pass the request options a second time. Ruby behaves differently from the other SDKs: its params include the request options, so nothing needs to be passed again there.